Two pods in one cluster and one host elsewhere already make up the most you should run against a single Claude Enterprise MCP tunnel. Stopping at three leaves room for the extra one that a change can add. A successful first connection proves little when you are over the maximum, because the refusal can arrive at a later reconnection. The maximum behind this guidance is 4 tunnel clients on a tunnel at a time, where every pod or host running the tunnel stack is a client.